An agent built in the Claude Console and then run from code relies on Claude Managed Agents, which is still a beta feature. On Claude Platform, features that have not yet joined the standard API are reached through beta headers. For Managed Agents, on the Claude API and Claude Platform on AWS, the beta header that is needed is `managed-agents-2026-04-01`.